Claude Code pairs a model that reasons about your code with built-in tools for file operations, search, execution, and web access. Those tools are enough for most coding tasks. On top of them sits the extension layer, a set of features you add yourself: CLAUDE.md, output styles, skills, code intelligence, MCP, subagents, dynamic workflows, cross-session messaging, hooks, and plugins with their marketplaces. Extensions serve three purposes in Claude Code: customizing what Claude knows, connecting it to external services, and automating workflows.